**First steps for a direct cloud setup of the Claude Office add-in**

To start configuring the Claude Office add-in for Vertex AI, Bedrock, or an LLM gateway, an admin goes through three steps in order: add Anthropic's plugin marketplace, install the plugin, and launch setup from within the session.

```bash
claude plugin marketplace add anthropics/financial-services
claude plugin install claude-for-msft-365-install@claude-for-financial-services
```

The third step is a slash command typed in the session, `/claude-for-msft-365-install:setup`. The plugin that these steps put in place is `claude-for-msft-365-install`.